**One default, with an opt-out: MCP's schema dialect design**

Existing schemas need a migration path, implementers need flexibility that does not require changing the protocol, and JSON Schema best practices support declaring a version. For those reasons a Model Context Protocol (MCP) schema may name its own dialect with `$schema`. A single default, 2020-12, still applies otherwise, because several equal versions would bring fragmentation and unpredictability, no default would add boilerplate, and draft-07 is older and less capable. This reasoning comes from SEP-1613, created on 2025-10-06.